# Claude for Legal in Word and Excel

Claude for Legal is Anthropic's `claude-for-legal` GitHub repository of plugins for legal work. A plugin bundles skills, and many skills are written for the Microsoft programs that lawyers already use.

**Word.** Every skill in the repository that touches a contract is authored for the Claude for Word sidebar, and its output mode is tracked changes. The group consists of `commercial-legal:review` (vendor agreements, NDAs and SaaS subscriptions), `commercial-legal:amendment-history`, `ip-legal:ip-clause-review`, `ai-governance-legal:vendor-ai-review`, `privacy-legal:dpa-review`, and the diligence extraction in `corporate-legal`. The README says a reviewer accepts or rejects each change exactly as they would for a human markup, and that numbering, defined terms, cross-references and styles are preserved.

**Excel.** Four skills produce workbooks. `corporate-legal:tabular-review` writes a multi-sheet `.xlsx` that includes a sources sheet. `litigation-legal:claim-chart` lays out a claim chart element by element, with citation columns. `corporate-legal:entity-compliance` writes the compliance register with deadline columns, and `commercial-legal:renewal-tracker` exports the renewal register sorted by cancel-by date.

**Reaching the skills.** Claude for Microsoft 365 is installed from Microsoft AppSource. After installation, typing `/` in the sidebar brings up the skills of any plugin that the user has enabled. Connectors, which let Claude read from and, where scoped, write to a team's systems, are reachable from the same surface. One thread can span Word, Excel, PowerPoint and Outlook.

Both a tracked-changes markup and a workbook carry the repository's standing warning: every output is a draft for attorney review and is not legal advice.